Lena, a technical writer, leaves Claude Code working in a background session to check links across her docs. Claude's throwaway notes and intermediate lists trigger permission prompts and clutter her project folder.

Each background session has a place for such files. Claude Code sets `CLAUDE_JOB_DIR` to that session's `~/.claude/jobs/<id>` directory, and the shell commands the session runs inherit the variable. Scratch files belong in `$CLAUDE_JOB_DIR/tmp`, where Claude's `Write` and `Edit` tool calls do not prompt for permission. Lena tells Claude to keep working files there, and her own script does the same:

```bash
grep -rn "http" docs/ > "$CLAUDE_JOB_DIR/tmp/links.txt"
```

The directory is removed when the session is deleted. Lena has the final broken-link report saved in her project, because anything left in the job directory disappears with the session.